**Plain labeled lines in the Claude Code terminal**

Plain labeled lines are the form that Claude Code's terminal output takes once a user opts in to its plain-text rendering. This presentation serves people who rely on a screen reader and want to follow what Claude is doing. It can be switched on with a command-line flag, an environment variable or a setting, and the feature that produces it is Claude Code's screen reader mode.